Claude Science, Anthropic's tool for scientific research, covers three core kinds of work. Researchers can search scientific databases, run hours-long analyses and GPU jobs on their own computing clusters, and turn raw data into reproducible figures. Each figure is delivered together with the code that produced it, which lets the researcher check how the result was reached.